To see how closely Claude Code's suggestions match what a team needs, the figure to check is the suggestion accept rate. To see how much code from Claude Code developers really take and put to use, the figure is lines of code accepted. Per Anthropic's guide "Scaling agentic coding across your organization", these two numbers belong to Activity Metrics, Claude Code's built-in tracking of productivity.